**Worked example: choosing how to send two files in a long Claude API session**

An analyst tool runs multi-day conversations on Claude Opus 5.6, a model with preserved thinking. It resends the history on each request, and that history has to pass the prefix check, which can invalidate thinking if an earlier message has changed. Two files need to go into the conversation.

*A finished design document.* It lives in object storage, never changes, and is reachable through signed URLs that expire. By the next day the original link is dead, and the tool generates a new one with a different query string. The substitution is safe. What the API compares for a file sent by URL is the fetched bytes, and both links return the same file.

*A chart at a fixed address.* A nightly job overwrites the image while its URL stays constant. Here the stable link offers no protection, because the comparison is on bytes and those differ after the job runs. A URL is the wrong choice for this file. The tool should supply the chart as base64 or through a `file_id`, beginning with the first request that includes it.

| File | URL text | Content | How to send it |
|---|---|---|---|
| Design document | Changes on re-signing | Fixed | URL, refreshed when it expires |
| Nightly chart | Fixed | Can change | `file_id` or base64 from the start |

In testing, the team sets `prefix_mismatch_behavior` to `"error"`, which gives the error on any model with preserved thinking.